Why can't Claude download a missing Python library while running code server-side on the Claude API? The container in which that code runs is fully sandboxed and cannot reach the internet, so no other packages can be installed at runtime. The task has to rely on pre-installed libraries such as numpy, scipy and openpyxl. This restriction belongs to the code execution tool, declared with the type `code_execution_20260120`.